**Is there a way to reset a session's idle timer without changing anything about it? I don't want to lose files when I unpause.**

There is. On a self-hosted Claude Managed Agents server, an update session request with no changes resets a session's idle time. Send it as an administrator, once to each session that is idle or `paused`.

Timing matters when the agent is paused. After a pause request, the agent's `status.type` can be `pausing`, so wait until it reaches `paused`. Then send the update requests just before you unpause the agent. The step is needed because idle time can keep counting during a pause, and a session beyond its idle limit can lose its `/workspace` volume soon after the agent becomes active again.